**A pairing session on a Claude Haiku 4.5 agent**

Two engineers were looking at an agent that they had built with Claude Managed Agents on Claude Haiku 4.5.

**Priya:** I'd like it to think longer on the hard tickets. On the Messages API, extended thinking has `budget_tokens`. Where does that go for an agent?

**Marcus:** Nowhere. You're thinking of the `thinking` field on a Messages API request, where the `"enabled"` type requires `budget_tokens`. That type is deprecated, by the way. An agent in Managed Agents doesn't have a `thinking` field at all, because Managed Agents decides the thinking configuration.

**Priya:** What did it decide for us?

**Marcus:** Extended thinking, which means Claude thinks against a token budget. Agents on Claude 4.5 models get that, and Claude Haiku 4.5 is one of them.

**Priya:** Then there is a budget. Can I raise it some other way?

**Marcus:** No. It's fixed, and developers can't change it, up or down.

**Priya:** Could I at least read what the agent is reasoning about? Our session log has `agent.thinking` events in it.

**Marcus:** Those tell you that the session is making progress. They carry no thinking text, so there's no reasoning in them to print or store.

**Priya:** So our dashboard's "reasoning" column can't be filled from that event.

**Marcus:** Right. Use the event to drive an activity indicator and drop the column.

Priya recorded three items in the ticket: no `thinking` field exists on the agent, the extended thinking budget for Claude Haiku 4.5 in Managed Agents is fixed, and `agent.thinking` is a progress signal only.